**Undoing a `tool_removal` of the wait tool**

Suppose a `tool_removal` block withdrew the wait tool from a Claude Messages API conversation that still holds running or late results from async tools. The repair is one `system` message, placed last in `messages` so that it follows the final `user` message. Applications that don't use a message thread continue to include it on subsequent requests. Those on a thread carry the block in the continue request that delivers the tool result. The message's content is a `tool_addition` block:

```json
{"role": "system", "content": [{"type": "tool_addition", "tool": {"type": "tool_reference", "name": "wait"}}]}
```